Saved sessions in a lab-notebook assistant for chemistry students can be reopened in either of two tiers: the premium one runs Claude Fable 5.2, and the basic one runs a model released earlier. Each saved transcript includes the thinking blocks, Claude's reasoning from previous turns.

Reopening on Claude Fable 5.2 is the safe case. On the Claude API, thinking blocks passed back unchanged to a model that can read them keep the prompt cache intact, so the app should store and resend them exactly as received.

Reopening on the basic tier is different. No model released earlier can read thinking blocks from Claude Fable 5.2 or Claude Mythos 5.2. The API drops those blocks on that request, the messages cache changes from their position onward, and nothing preserves it. Caches are also scoped to one model, so the switch itself forces a rebuild. A session is best resumed on the model that started it.